December 2, 2025 is the date that matters for chat and Cowork (local mode) under the unified HIPAA configuration on Claude Enterprise plans: those two features require a Business Associate Agreement (BAA) accepted after it, because coverage varies with the BAA version. Protected health information (PHI) belongs only in features marked covered. To settle whether a given feature qualifies, consult the authoritative list, which is the Implementation Guide for HIPAA Entities on the Anthropic Trust Center.